**Q: Say a Pro user won the Claude 4 Invite Contest. After the four months ran out, were they stuck on Max?**

No. When the four prize months of the Max plan expired, a winner of the Claude 4 Invite Contest was put back into the original subscription or plan held before winning. A Pro user returned to Pro, and a Free user returned to the Free plan.

The same rule covered winners who had been on Max from the start. Their prize took the form of a $100 off coupon applied for four months, and once those months ended they were back on the Max subscription they had started with.